**Webhook signature verification in Scribe pipelines**

The Scribe Transcription Pipeline use case of the partner-built Zoom plugin for Claude includes a warning about webhooks, which are one way to monitor Zoom AI Services Scribe batch jobs. It lists as a common failure point "webhook signature verification implemented after JSON parsing instead of on raw body". The check belongs on the raw request body. The plugin's `webhooks` skill is the optional skill for webhook hardening.